**Broken JSON that stops `/sandbox` from saving in Claude Code**

Malformed JSON in `.claude/settings.local.json` keeps Claude Code from saving a Bash sandboxing change, because the `/sandbox` command writes its changes to that file. The remedy is to open the file and correct its JSON. You can tell that syntax is the problem from the message itself: Claude Code shows `Sandbox settings not changed`, and the reason it gives begins with `Invalid JSON syntax in settings file`.